When should a React Native app built on the Zoom Video SDK start listening for events, and where should those events go? One answer is to set up the listener or listeners early and to route all event types through a single, centralized state handler. That advice comes from the Event Handling Pattern example in the partner-built Zoom plugin for Claude, published in the anthropics/knowledge-work-plugins repository on GitHub.